**Five Ways to Reduce a Research Risk**

Anthropic's Bio-Research plugin includes a scientific-problem-selection skill, and its second part, Skill 2, is called Risk Assessment and Assumption Analysis. There a scientist scores each project assumption from 1 (very likely to hold) to 5 (very unlikely). Assumptions at level 4 or 5 count as high risk, and the skill offers five mitigation strategies for them, each framed as a question.

*Move high-risk tests earlier.* Can a quicker, cruder test answer most of what is needed? A researcher facing a 2-year wait to validate that a new cell type exists could use existing markers as a proxy, try a simpler model system first, or raise confidence with computational predictions.

*Test multiple candidates.* Can several be run in parallel to raise the likelihood of success? One kinase becomes a panel of 10, one engineered organism becomes a library to build and test, and one therapeutic target becomes 3 related targets.

*Reframe the question.* Can the scope be adjusted so that fewer critical assumptions remain while impact is maintained? Searching for new enteroendocrine cell types is high risk because they may not exist. Better characterizing known but incompletely understood types carries lower risk.

*Change the system.* Does another biological system offer similar scientific value at lower technical risk? Intestinal epithelium is hard to manipulate genetically, whereas easier options exist for liver.

*Add complementary approaches.* Can a parallel method de-risk the main assumption? Adding spatial transcriptomics to scRNA-seq supplies biogeographic context and validates the existence of a cell type earlier.